Claude Code with a Claude Console API key is eligible under Anthropic's Business Associate Agreement (BAA) under one condition: zero data retention (ZDR) must be enabled. ZDR is for qualified accounts. When ZDR is not enabled, Claude Code that authenticates with a Console API key is not eligible for BAA coverage.